**Q: I don't have our local rules or sample motions handy today. I gather the legal-clinic setup lets me skip an upload and keeps track of what's missing. Is that so?**

Yes. For each upload in the cold-start interview, the setup for the legal-clinic plugin in Anthropic's claude-for-legal repository, the supervising attorney has three options: paste the contents, share a file path, or say "skip for now." This covers the handbook, filing guides, local rules, intake forms, example case files, sample motions and sample client letters. The skill has Claude flag a skipped item as a gap in the practice profile so that you can fill it later. Claude is also to note the consequence: `/ramp`, `/draft` and `/client-letter` will be thinner or fall back to defaults.